**Choose where to import from** is the first step of the import dialog in Claude Desktop 6.6395.0 or later, shown in Claude for Government organizations that allow export and import between computers in addition to the web app import. It has two rows. **From the web** is the import from Claude for Government Web, the web app. **From another computer** is for a zip file and has a **Choose file** button.